**Q: Vaults for agent credentials: GA yet? Which platforms? ZDR-eligible?**

Vaults, which store third-party credentials that you reference at session creation, are part of Claude Managed Agents, and Managed Agents is in beta. The beta header is `managed-agents-2026-04-01`.

The beta is available on three platforms:

- Claude API
- Claude Platform on AWS
- Claude Models on Google Cloud (Anthropic managed)

Managed Agents is not eligible for zero data retention (ZDR). The one exception is self-hosted Managed Agents under Legacy ZDR. Sessions are stateful resources, and their transcripts persist until you delete them.